**Q: Does the riv2025-long-horizon-coding-agent-demo repo default to the same Claude model everywhere?**

It did not when LEARNINGS.md was written. That file, in Anthropic's archived repository for the AWS re:Invent 2025 demo, found four model references that did not all agree:

- The `Makefile` `DEFAULT_MODEL` was `us.anthropic.claude-opus-4-6-v1`.
- The `bedrock_entrypoint.py` fallback was also `us.anthropic.claude-opus-4-6-v1`.
- The `src/config.py` constant was `us.anthropic.claude-sonnet-4-5-XXXXXXXXXX-v1:0`.
- `docker-compose.yml` had `claude-opus-4-5-XXXXXXXX`.

The X characters are placeholders in LEARNINGS.md. Only the first two matched. `src/config.py` differed in two ways: it named a different model, Sonnet rather than Opus, and used a different ID format that includes a `:0` version suffix.